One test question about parking permits keeps flipping between pass and fail in a city-services chatbot, and its developer wants to follow that single case across rounds and read the conversation behind it. Her copy of the claude-api skill has no `build-report.mjs`.

The lite builder is enough for this. In a `/claude-api hillclimb` run, `shared/evals/report/build-report-lite.mjs` (relative to the skill's base directory) is the builder used when the full viewer is absent. Run with `node` or `bun` on `.claude/hillclimb/<flow>/` after the eval runner exits, it writes a summary table plus one row per case. Each case row carries the primary metric for every round and links to the trace files, the saved conversations. It also writes `trajectory/scores.tsv`, as the full viewer does. Only the primary metric appears in the lite report, so latency and cost are read from the status table in `narrative.md`.